**Organization resources in the Anthropic Terraform provider**

Organization resources are the Anthropic Terraform provider's resource types that call the Admin API. They manage an organization's workspaces and workspace members, its service accounts and federation rules, its encryption keys, and its OpenTelemetry destinations. Examples include `anthropic_workspace`, `anthropic_service_account`, `anthropic_external_key`, and `anthropic_telemetry_destination`. They cover only part of the Admin API. For the remainder, such as Developer API keys, invites, and usage reports, call the Admin API directly.